Kwame, a software developer, is happy for Claude to use some actions in his issue tracker freely, wants to be asked about others, and wants one shut off. So far he has typed reminders such as "check with me first" into each chat.

Claude's connector pages have a setting for this. Kwame opens claude.ai/customize/connectors/yours, selects the tracker's connector, and finds **Tool permissions**. Tools are the actions a connector lets Claude take in the service, and he can assign one of four levels to a whole group of tools or to a single tool:

* **Always allow**
* **Needs approval**
* **Always ask**
* **Blocked**

If he wants Claude to request approval even in **Auto** mode, **Always ask** is the level to select. That option is not offered on every account, so it may be missing from his list.